After a three-day medical education conference on Zoom Events, the program coordinator, Dele, wants attendee feedback, the text of the chat, and a tailored report pulled automatically into his review folder. His developer guessed the permission names and asks him to confirm them.

The partner-built Zoom plugin in Anthropic's knowledge-work-plugins repository has a granular OAuth scopes reference that names the permission for each Zoom Events endpoint. "Get event survey report" uses `zoom_events:read:list_session_surveys`, a name that mentions sessions even though the endpoint is the event survey report, so a guess based on the endpoint's title would miss it. "Get chat transcripts report" uses `zoom_events:read:chat_transcripts`, and "Get custom report" uses `zoom_events:read:custom_report`. Each of the three is also listed with an `:admin` suffix, such as `zoom_events:read:custom_report:admin`.